**`CLAUDE_CONFIG_DIR` and Claude Code background sessions**

`CLAUDE_CONFIG_DIR` is an environment variable that changes which config directory Claude Code uses, and the state of background sessions is stored under that directory. Without the variable, the location is `~/.claude`. With it set, the supervisor (the background service that runs the sessions listed in agent view, a research-preview feature) uses the given directory instead of `~/.claude`. That supervisor runs as a separate instance with its own sessions.